**Troubleshooting: Claude Code refuses to start on a managed machine**

*Symptom.* Claude Code stops at launch, or ends a session, on a machine that your organization's managed settings govern.

*Where to look.* Claude Code v2.1.274 or later logs the OpenTelemetry event `claude_code.managed_settings_resolved` to the telemetry backend you configure. Filter on `managed_settings.trigger`, which is `"startup"` for the session-start event, `"change"` for a later change in the managed settings or the policy helper's state, and `"refused"` when a managed settings policy stopped the session. Only `refused` events carry `error.type`, which gives the reason:

| `error.type` | Cause |
|---|---|
| `"helper_failed"` | A run of the policy helper, whose output can serve as the managed settings, failed |
| `"policy_invalid"` | The managed settings contain an error that blocks startup, or an admin source failed to load for a reason other than a denied read, so Claude Code can't check organization login or provider enforcement |
| `"provider_not_allowed"` | The session would use an API provider, or send a provider's traffic to a host, that the managed `allowedProviders` list doesn't allow (v2.1.285 or later) |
| `"consent_rejected"` | The user rejected the security approval dialog for server-managed settings |
| `"force_refresh_failed"` | The settings fetch that `forceRemoteSettingsRefresh` requires failed |
| `"gateway_rejected"` | A Claude apps gateway answered the managed settings load with HTTP 403 |
| `"version_below_minimum"` | The version is below `requiredMinimumVersion` or above `requiredMaximumVersion` |
| `"_OTHER"` | A cause without its own value, such as a gateway settings load that failed some other way |

*If no event arrived.* Claude Code doesn't export the refusal event from an interactive session in a folder that the user hasn't trusted, so a missing event doesn't rule out a policy refusal.